The Zoom plugin's Meeting SDK forum-questions reference, part of a partner-built Claude plugin in Anthropic's knowledge-work-plugins repository, sets a first step for web questions about "hide UI", "toolbar" or "meeting info". That step is to confirm whether the developer uses Client View (CDN, `ZoomMtg`) or Component View (npm, `ZoomMtgEmbedded`). Its reason is that some UI changes are possible in only one of the views, while others are not supported at all.